# Design note: value-based approval in Claude Code server-managed settings

For several environment variables, Claude Code looks at what an administrator delivered, not only at the variable's name. This applies to the `env` block of server-managed settings, which Claude for Teams and Claude for Enterprise organizations configure in the claude.ai console. It matters in sessions where Claude Code asks the user to approve sensitive settings in a security dialog, such as interactive sessions that fetch settings with an API key or `CLAUDE_CODE_OAUTH_TOKEN`.

| Variable | Value that skips the dialog | Its only effect |
| :- | :- | :- |
| `CLAUDE_CODE_DISABLE_NONESSENTIAL_TRAFFIC`, `DISABLE_ERROR_REPORTING`, `DISABLE_TELEMETRY`, `DO_NOT_TRACK` | Truthy, such as `1` or `true` | Turns tracking, reporting or other nonessential traffic off |
| `API_FORCE_IDLE_TIMEOUT` | Truthy | Turns the body idle timeout on |
| `ENABLE_BETA_TRACING_DETAILED` | Falsy, such as `0` or `false` | Turns detailed tracing off |
| `OTEL_LOG_RAW_API_BODIES` | Falsy, such as `0` or `false` | Turns raw API body capture off |

In each row, any other non-empty value requires the user's approval.

The direction differs between rows, which makes the values easy to confuse. For the four privacy toggles, `1` applies quietly and `0` prompts. For the two tracing and capture variables the reverse is true: `0` applies quietly and `1` prompts. None of the entries in this block asks for approval on current versions:

```json
{
  "env": {
    "DISABLE_TELEMETRY": "1",
    "DO_NOT_TRACK": "true",
    "API_FORCE_IDLE_TIMEOUT": "1",
    "OTEL_LOG_RAW_API_BODIES": "false"
  }
}
```

One entry depends on the client version. Until v2.1.248, Claude Code raised the dialog for `API_FORCE_IDLE_TIMEOUT` at every non-empty value, truthy ones included.